A sponsor's document manager is handed a draft protocol and wants to know what its cover page should contain before filing it. The draft came from the clinical-trial-protocol skill in the anthropics/healthcare repository, whose Step 2 (Protocol Foundation) has a list of quality checks to verify before finalizing.

The first check covers the title page and names seven required elements: a metadata table, the protocol ID, a confidentiality statement, sponsor information, the title, regulatory IDs and a footer. The second check requires that all six sections, 1 through 6, are included after the title page. She can use the same two checks on `waypoints/02_protocol_foundation.md`: look for each of the seven elements at the top of the file, then confirm that Sections 1-6 follow.